**A colleague shared a whole folder of artifacts, and later moved some things around. I've been filtering on artifact sharing updates in the Compliance API. Which events should I be looking at for folders?**

Folder sharing has its own activity types in the feed at `GET /v1/compliance/activities`. When people change a folder's sharing, the change is recorded on the folder as `role_assignment_granted` or `role_assignment_revoked`. Moves are recorded as `claude_artifact_moved` and `claude_artifact_folder_moved`. These four types matter because a person can have access to an artifact through a folder it is in, or a folder above that one, even when the `audience` on the artifact's `claude_artifact_sharing_updated` activity is empty.